# Troubleshooting injected commands in Claude Code skills

Injected commands are `` !`<command>` `` placeholders in a skill's `SKILL.md`. Claude Code runs them and substitutes their output before Claude gets the skill. Match your symptom below.

**The placeholder appears unchanged.** Look at the character before `!`. In `` KEY=!`cmd` `` it is `=`, so nothing runs. Move `!` to the start of a line or put whitespace in front of it.

**A placeholder printed by another command didn't expand.** This is expected. Claude Code substitutes once over the original file and treats output as plain text, with no second pass.

**The text reads `[shell command execution disabled by policy]`.** `"disableSkillShellExecution": true` is set. It covers skills and custom commands from user, project, plugin, synced and additional-directory sources, while bundled and managed skills are exempt. If it comes from managed settings, users cannot override it.

**The invocation fails with this message:**

```
Skill <name> requires bash (`shell: bash` in frontmatter) but Git Bash was not found
```

The frontmatter says `shell: bash` and bash isn't available, which happens on Windows without Git Bash. No command ran.

**The injected text names a background task and a file.** The command exceeded the Bash tool's default 2-minute timeout and was moved to the background. The skill still rendered, and the named file collects the output.

**A slow command aborted the whole skill.** Some commands are never auto-backgrounded by the Bash tool. Claude Code kills those at the timeout, and that failure aborts the invocation. The PowerShell tool follows the same timeout and backgrounding behavior.